**How can I tell that 30-day retention really took effect for my workspace? Is clicking Save enough?**

**Save** alone doesn't do it. After you select **Standard data retention** on the Claude Console Data retention page (`platform.claude.com/data-controls/retention`) and click **Save**, a confirmation dialog asks you to review and accept the terms that apply to data retention for that workspace. Retention turns on only once you accept.

To verify, reload the page and check that the workspace has **Standard data retention** selected (some organizations see it named **Anthropic managed**). From then on, that workspace's requests to Covered Models succeed. Those are the models requiring 30-day retention, such as Claude Opus 5.6 and Claude Fable 5.2. These steps are for organizations with legacy zero data retention (Legacy ZDR).